**Moving a travel planner to Google's managed platform**

A developer is porting a trip-planning chat app that uses `claude-sonnet-5-6` to Claude Models on Google Cloud (Google managed). While designing how cut-off itineraries continue, she notices that a resuming request may change a field named `thread`, and she wonders whether turning on continuation unlocks it there.

It doesn't. Message threads are a separate feature, and the Google-managed platform doesn't offer them. That holds whether Resumable Messages is enabled or not, so the beta header `resumption-2026-10-08` makes no difference to thread availability.

Resumable Messages itself is available in beta on this platform. A paused turn can return a resumption token, and a follow-up request sends that token along with the appended blocks to continue the itinerary. She can build on that, and should design the Google-managed version of the app without message threads.